**`addTable({ placeholder })` in pptxgenjs**

`addTable({ placeholder })` takes only the x and y of the named layout placeholder, so Anthropic's pptx skill says always to pass `w`. When the table auto-pages onto further slides, it ignores the placeholder and runs off the slide. The skill lists three steps for that case. Pass `x`, `y` and `autoPageSlideStartY`, the last equal to `y`, or continuation pages are laid out from the top margin. Give the layout a `margin` whose bottom clears the footer. Fill the continuation slides' titles through `slide.newAutoPagedSlides`.